`Anthropic4xxException` catches every 4xx response in the Claude C# SDK, and `Anthropic5xxException` catches every 5xx. For a status such as 402, which has no class of its own, catch `Anthropic4xxException` and compare `StatusCode`. The single-status classes are `AnthropicBadRequestException` (400), `AnthropicUnauthorizedException` (401), `AnthropicForbiddenException` (403), `AnthropicNotFoundException` (404), `AnthropicConflictException` (409), `AnthropicContentTooLargeException` (413), `AnthropicUnprocessableEntityException` (422), `AnthropicRateLimitException` (429), `AnthropicGatewayTimeoutException` (504), and `AnthropicOverloadedException` (529). All of them belong to the `Anthropic.Exceptions` namespace.